# Design note: tighter limits in the Code tab of Claude Desktop v6.28899.2

Claude Desktop v6.28899.2, released on 2026-11-19, narrowed several things that Claude could do in Code sessions. Three are described here with the exceptions that came with them.

## Commands that run arbitrary packages

An allow rule names commands that are permitted. Auto mode began to disregard allow rules broad enough to run any package, leaving those commands to its safety check. The commands covered were `pnpm dlx`, `npm exec`, `yarn dlx`, `bun x` and `pnpx`. Naming the package kept a rule in force:

```
Bash(pnpm dlx *)          ignored by Auto mode
Bash(pnpm dlx cowsay:*)   still works
```

## Previews of local files

Claude stopped running code inside a PDF, picture or video, and with PDFs it was limited to looking. When an HTML or SVG file embedded or called a site, that site appeared signed out. A file opened by Claude loaded web content and followed links only once the person chose Load web content or opened the file themselves.

## The built-in browser

At organizations with zero data retention for Claude Code, Claude could no longer use claude.ai or artifact pages through the built-in browser during Code sessions. Third-party deployments were outside this change.

The three limits have different triggers. The package rule depends on the permission mode and on how the rule is written, the loading of web content depends on who opened the file, and the browser limit depends on the organization and the type of deployment.